Picture a shell that you also use for other work, where a proxy variable or an `ANTHROPIC_` variable is still set. That shell isn't suitable for bringing up the Docker Compose stack of a self-hosted Claude Managed Agents server, and neither is one with `CMA_` or `SSL_CERT_` variables. Switch to a terminal without any of them. Then check how the stack was launched, and repeat the same `-f` options or `COMPOSE_FILE` value when you run `docker compose up`.